A checkpoint in Claude Agent SDK file checkpointing is a prompt that the app sends to start a turn. The UUID of that prompt's user message, read as `message.uuid`, is the restore point passed to `rewindFiles()` (TypeScript) or `rewind_files()` (Python). User messages that carry tool results have a UUID as well, but that UUID is not a checkpoint and shouldn't be saved as a restore point.